A transport in the Model Context Protocol (MCP), as defined by specification revision 2026-07-28, is a binding. It covers three things: how messages are framed and delivered, how request metadata is carried, and how cancellation and termination are signaled. The meaning of the messages falls outside its scope. Protocol semantics and message patterns belong to the core MCP protocol, so they are identical whether a client and server talk over stdio, Streamable HTTP, or a custom transport.